**Q: When is a full multi-change latency search on a Claude API workload worth doing? We don't have an eval yet, just a slow endpoint.**

Not yet, in your case. The measured search is a staged method for cutting the latency of a Claude API workload by weighing many changes against each other on an eval, and it rests on three conditions. The project needs an eval that covers the workload in question. The goal has to be comparing many changes. And a budget for measuring must be approved, or about to be approved.

All three have to hold. Your project is missing the first, so the approach to use is trying one change at a time. The same applies to a team that has an eval but no measuring budget.